US dollars are currently the single supported currency for the budget of a Claude Managed Agents deployment, so the one available value is "USD". Another code joins the closed set of accepted values only once that currency is priced. Codes follow ISO-4217 in uppercase, and the public beta Anthropic Terraform provider returns them in `budget.limit.max_list_cost.currency` on its `anthropic_beta_deployment` data source.

```hcl
locals {
  currency = data.anthropic_beta_deployment.example.budget.limit.max_list_cost.currency
}
```